`setRawDataResolution(ZoomSDKResolution_720P)` is the call that the Windows example in the Zoom plugin's Raw Recording guide uses to set the resolution of raw video. It is made on the helper returned by `GetRawdataRendererHelper()`, before subscribing to `RAW_DATA_TYPE_VIDEO`. The guide says Windows uses the same Zoom SDK raw data API as Linux and that subscription happens after joining the meeting:

```cpp
auto* pRawDataHelper = GetAudioRawdataHelper();
pRawDataHelper->subscribe(new AudioRawDataDelegate());

auto* pVideoHelper = GetRawdataRendererHelper();
pVideoHelper->setRawDataResolution(ZoomSDKResolution_720P);
pVideoHelper->subscribe(userId, RAW_DATA_TYPE_VIDEO, new VideoRawDataDelegate());
```